The logs for Lakshmi Rezaei's podcast-summary backend say only "request failed." She calls the Claude API over raw HTTP and wants to record useful details whenever a bad experimental-feature name slips into her configuration.

An invalid name in the `anthropic-beta` header, which enables beta features, produces a `400` response with this body:

```json
{
  "type": "error",
  "error": {
    "type": "invalid_request_error",
    "message": "Unexpected value(s) `invalid-beta-name` for the `anthropic-beta` header. Please consult our documentation at platform.claude.com/docs or try again without the header."
  },
  "request_id": "req_011CcnGfC9fELffo2EALu4Wd"
}
```

Two fields are called `type`. The outer one is `"error"`, while the one nested in the `error` object holds the category, `invalid_request_error`, beside the readable `message`. The `request_id` sits at the top level, outside `error`. Her logger should read the category and message from the nested object and the ID from the root.